Marisol runs a two-person translation agency and uses Claude for drafting and research. She wants to add web lookups to that work, and her business partner, who maintains their small website, would like help finding programming documentation too. They would prefer one add-on that covers both jobs.

Exa is a candidate for them. It is a connector listed in the Claude marketplace on claude.com, meaning an add-on that can be added to Claude. The one-line description on its listing reads "Web Search + Code Docs Search," which names both things the partners are after: searching the web and searching code documentation.

To get it, Marisol goes to https://claude.com/marketplace/plugins/exa-connector and selects "Add to Claude." That link opens in a new tab.